Several engineers at a wind farm operator share one secret key for a turbine-report summarizer, pasting it into each laptop's settings. When someone leaves, nobody is sure who still holds it. The team would rather grant access through the company's existing Azure accounts.

Claude in Microsoft Foundry supports Microsoft Entra ID authentication, which manages access with Azure role-based access control (RBAC) and integrates with an organization's identity management. Setup takes three steps:

1. Enable Entra ID authentication for the Foundry resource.
2. Obtain an access token from Entra ID, for example with the Azure CLI command `az account get-access-token`.
3. Send the token in the request header.

```text
Authorization: Bearer {TOKEN}
```

Requests go to `https://{resource}.services.ai.azure.com/anthropic/v1/*`, the same endpoint format that API keys use. Each engineer needs an Azure RBAC role on the resource, such as **Foundry User** or **Cognitive Services User**.